The internal-investigation skill in Anthropic's employment-legal plugin (claude-for-legal repository) keeps records about interviews without taking part in them. It logs interview notes but does not interview witnesses. For Upjohn warnings, it tracks whether they were given, but it does not give them and does not replace them. The skill lists both points among the things it does not do.